The screens at a zoo's enclosures display a daily animal fact, and each screen accepts a single line of text. The Ruby job that has Claude write these facts in bulk stores each reply's content as it comes, which is a list of pieces and not the sentence the screens expect.

In the Claude Ruby SDK, a succeeded Message Batch result holds its reply in `result.message.content` as content blocks, each with a `type`. The plain text comes from keeping the blocks whose type is the Symbol `:text` and joining them:

```ruby
result = entry.result # an entry from results_streaming
if result.type == :succeeded
  text = result.message.content.filter_map { |block| block.text if block.type == :text }.join
end
```

`filter_map` drops blocks of any other type. Before a fact goes on a screen, the job checks `result.message.stop_reason`, since `:succeeded` also includes refused and cut-off replies.